Exercising a whole Claude Code hook workflow calls for a test scenario with setup, a run, a check and cleanup. Setup exports `CLAUDE_PROJECT_DIR="/tmp/test-project"` and `CLAUDE_PLUGIN_ROOT="$(pwd)"`. The run passes an empty JSON object to a SessionStart hook, and the check looks for the file it should have created:

```bash
echo '{}' | bash hooks/session-start.sh
if [ -f "/tmp/session-initialized" ]; then
  echo "✓ SessionStart hook works"
else
  echo "✗ SessionStart hook failed"
fi
```

Cleanup is `rm -rf "$CLAUDE_PROJECT_DIR"`. The plugin-dev plugin's hook-development skill recommends this integration testing in `references/advanced.md`, where the script is named `integration-test.sh`.